**Where to look up a tunnel setting or a maximum**

To learn the lifetime of a credential for a Claude Enterprise MCP tunnel, or to check a maximum before adding a cluster or host, open the reference titled Limits and credentials. A question about a proxy setting or a value for the chart that deploys the tunnel stack has a different home. Those two subjects, proxy settings and chart values, are covered in the reference titled Configuration.